"Understanding the business value of Claude Code" is an article that Anthropic published on December 3, 2026. It shares findings from the IDC Business Value Solution Brief for Claude Code, a study by IDC that Anthropic sponsored. The study examined how four U.S. organizations use Claude Code, a coding agent, across the software development life cycle (SDLC). It also estimated the tool's impact in three areas: developer time savings, software delivery speed, and code modernization.